Growth meetings at a journaling app keep returning to one question: which customers use the Claude-written weekly reflection, and what does it spend in tokens? The developer currently joins a usage export to a customer table by hand.

Claude's OpenTelemetry traces can go straight to a product-oriented partner. Mixpanel receives Claude traces tied to your users. PostHog, an all-in-one platform for building products, is a partner destination as well. A trace is the record of one request, made of steps called spans, and traces serve to track token spend and latency.

An Admin adds Mixpanel or PostHog as a destination in the Claude Console or with the Admin API, or the developer enables SDK tracing by registering a tracer provider with the Anthropic SDK. Both routes report token usage for Messages API requests. The default Metadata only mode includes identifiers and token counts while leaving out prompts and responses.